**Reply to an access request: "Add `org:admin` to our operator service account"**

Request declined, with an alternative below.

You want the nightly reporting job for our Linked billing app to read per-customer usage from the Usage and Cost Analytics API, and the operator service account's token doesn't have the access. Linked billing belongs to Claude Platform OAuth, which is a Beta Service. The operator service account is the identity our app uses to check a customer's link status and to call the unlink endpoint, with an access token from Workload Identity Federation.

Your diagnosis is right. That account's federation rule grants `workspace:developer` by default and not `org:admin`, so it is the wrong credential for usage reports. Widening it is the wrong fix, though, because `org:admin` covers the whole Admin API, far more than reading usage. Give the reporting job its own Admin API credential instead: either an Admin API key or an OAuth access token with the `org:admin` scope.

Please also leave the existing rule as it is. The status check (`GET /v1/user_profiles/{id}`) and the unlink endpoint (`POST /v1/user_profiles/{id}/unlink`) depend on it:

- If the federation rule stops granting `workspace:developer`, both calls return `401`, the same code they return for a missing or invalid credential.
- If the caller is anyone other than the operator service account of the app in `oauth_app_id`, both calls refuse with `403`.
- A token that does belong to the operator service account but is limited to one session is also refused with `403` by both calls, so it can neither read a status nor unlink a customer.

The result is two credentials: the operator service account for status and unlinking, and a separate Admin API credential for usage.